**Annotating an inherited system prompt before a Claude migration**

A team moving a Claude API agent from an older model and prompt to a current model inherits instructions written years apart by different people. To lower cost at equal or better quality, it marks each line by the action the line provokes. Four illustrative lines:

```text
1. Verify twice before you answer.
2. Be maximally thorough.
3. Write a plan file before starting.
4. Narrate each step as you take it.
```

**Line 1** asks for repeated work. On representative benchmark evals, "verify twice" pushed per-case cost up 48%, through duplicate lookups and re-deliberation.

**Line 2** invites tool use that the task does not need. "Be maximally thorough" measured at +39% per case, and unneeded tool calls were the cause.

The size of both numbers makes sense next to the price of a tool round: one measured decomposition put a single extra round at roughly a third of the per-case cost. These two lines go to the top of the test queue.

**Lines 3 and 4** need evidence first. Each demands an artifact, meaning a visible trace in the transcript when the model complies. Plan-file writes and narration phrases can both be counted in transcripts the team already has. The same count works for forced reasoning blocks, capped or repeated reads, and per-edit suite runs. The marker's appearances in the prompt text are subtracted from the total, so that only the model's own activity remains.

The percentages are not tied to one model version. They indicate the shape of result to expect, so the team re-measures every line on its own eval with the model it is migrating to.